**Can switching providers get around invalidated thinking?**

It cannot. A harness that truncates or rewrites earlier turns on a model such as Claude Fable 5.2 meets the same preserved-thinking check on Microsoft Foundry, Google Cloud, Claude Platform on AWS and Amazon Bedrock. What may be missing after a move is the set of beta controls for testing or handling mismatches. Beta names stay the same wherever a platform offers them, and availability must be confirmed per beta, since each one lists the platforms it supports.